**Claude Opus 3: dates and successor?**

*Writing up our model history for the team wiki. When was `claude-3-opus-20240229` deprecated, when did it stop working, and what's the official successor?*

Anthropic notified developers of the deprecation on June 30, 2025, and Claude Opus 3 was retired on January 5, 2026. Those dates are for Anthropic-operated platforms such as the Claude API; partner-operated platforms like Amazon Bedrock set their own schedules.

For the wiki, it helps to separate the two stages. From June 30, 2025 the model was functional but no longer recommended, and once retired, requests to `claude-3-opus-20240229` fail. The recommended replacement is Claude Opus 4.8, with the model ID `claude-opus-4-8`.